The auth reference file of the `build-mcp-server` skill, `references/auth.md` in the mcp-server-dev plugin of Anthropic's claude-plugins-official GitHub repository, opens with a claim about deployment. It says that auth is the reason most people end up needing a remote MCP (Model Context Protocol) server, even when a local one would be simpler. The file's explanation is that OAuth redirects, token storage and refresh all work cleanly when a real hosted endpoint exists to redirect back to.